**A sample of industry-specific scan instructions**

Anyone who wants to see how Claude Code can be customized to look for industry-specific security weaknesses has a sample to read. It is described as covering compliance checks for GDPR, HIPAA and PCI DSS, along with financial services security and issues specific to e-commerce. The guide to custom security scan instructions for the Claude Code Security Reviewer Action, in the anthropics/claude-code-security-review repository, gives its path as `examples/organization-specific-scan-instructions.txt`.